Language support through LSPs, tool connections through MCPs, skills, agents and custom hooks can all reach Claude Code packaged together. That package is a plugin. LSPs exist for every major language. The official Anthropic plugin marketplace is where to install from, and the `/plugin` command is the entry point. In a managed environment, ask your administrator before adding a community plugin, because Anthropic neither reviews nor sanctions those.